**Tidying a long conversation list without deleting anything**

Kofi runs a tutoring app in which each student builds up dozens of conversations. To put finished ones away, he keeps a separate file of hidden conversation IDs, and it keeps drifting out of step with the real list.

The Claude Agent SDK for TypeScript has its own way to do this. Version 0.3.325 added `archiveSession()` and `unarchiveSession()`, along with an `archived` field on the sessions that `listSessions()` and `getSessionInfo()` return.

On 0.3.325 or later, Kofi can call `archiveSession()` when a student puts a conversation away and `unarchiveSession()` when the student wants it back. To draw the sidebar, he reads `archived` on each returned session and groups the rows by it, which replaces his separate file.